**Q: I'm new to this. I installed Claude Code on Windows, but when I type `claude` in the terminal the Claude Desktop app window pops up. Did I install the wrong thing?**

Probably not. An older version of Claude Desktop can register its own `Claude.exe` in the `WindowsApps` directory. That file may take priority on your PATH, the list of folders Windows searches when you type a command, ahead of the Claude Code command-line interface (CLI). The result is that `claude` launches the Desktop app and the CLI never starts. Update Claude Desktop to its latest version, which fixes the conflict.